**503 responses from the RBAC group default settings endpoint**

`POST /v1/organizations/claude_code/managed_settings/rbac_group_default` is the Claude API endpoint that writes the default Claude Code managed settings, within the beta Claude Code Managed Settings API for Claude Enterprise organizations. When a write to it returns `503`, the change may have applied anyway, so the status code alone does not show that the stored settings are unchanged. Retrying the write is safe.